Cutting a cloud sandbox off from every host does not cut it off from the material you attach to its session. In Claude Managed Agents (beta), attached GitHub repositories, memory stores and files stay available even when zero hosts are permitted. You get that closed state by choosing `limited` networking for the environment and setting no other networking field. From there, access grows only as you add entries to `allowed_hosts` or switch `allow_mcp_servers` or `allow_package_managers` to `true`.